**Drafting communications with the Blackbaud connector**

The Blackbaud connector lets Claude draft personalized thank-you notes and donor outreach that reference specific gifts. Claude retrieves the donor information and gift details from Raiser's Edge NXT and uses them in the draft. This suits following up on donations and acknowledging major gifts. Review these AI-generated communications before sending them, especially when they involve sensitive donor data.